**Q: I've been assigned to build the server side of Claude's Inference hooks. What should I know about how the requests behave?**

Inference hooks entered beta for Claude Enterprise organizations on August 5, 2026. You point Claude at your organization's AI security server, and each governed prompt across claude.ai, Cowork and Claude Code goes to it for an allow or deny verdict.

Four properties shape your design:

- **Blocking:** the prompt is held for your server's verdict before inference proceeds.
- **Signed:** the hook requests carry a signature.
- **Failure handling:** it is configurable, so your organization chooses how failures are treated.
- **Recorded denials:** every denial is written to the compliance Activity Feed.